# Troubleshooting: a WebSocket watch won't start in Claude Code

Claude Code's Monitor tool can connect to a WebSocket server and pass each message to Claude. When the watch is refused or fails, work through these checks.

### Is the URL well formed?

It has to use `ws://` or `wss://` and only ASCII characters. Embedded credentials and whitespace aren't allowed.

### Does it lead to an internal address?

URLs pointing at private, link-local, or cloud-metadata addresses are denied, and so are hostnames that your machine resolves to one. A proxy changes the picture: Claude Code doesn't check the address the proxy finds, so such a destination is reachable unless the proxy blocks it.

### Is the host blocked in settings?

Any host listed in `sandbox.network.deniedDomains` is denied. If managed settings have `allowManagedDomainsOnly` set, every host outside the managed allowlist is denied as well.

### Does the error read `could not resolve <host>`?

Behind a proxy, hand the hostname lookup to the proxy. Set this variable and restart Claude Code, which must be v2.1.319 or later:

```bash
export CLAUDE_CODE_PROXY_RESOLVES_HOSTS=1
```

### Is there a rule on all Bash commands?

A deny or ask rule written `Bash` or `Bash(*)` reaches WebSocket watches too. It explains a refused `Monitor` call, and it explains a prompt that appears even though you have a `Monitor` allow rule. Ask rules, and deny rules added mid-session, cover these watches from v2.1.319 onward. Replace the blanket rule with one that names the commands you actually mean, for example `Bash(rm *)`.